**Worked example: two developers import MCP servers into Claude Code**

Priya and Marco each run `claude mcp add-from-claude-desktop` to bring MCP servers from Claude Desktop into Claude Code. They get different failures.

**Priya's case: a name.** Her server is called `team.notes`, and the import reports an invalid name. Claude Desktop allowed the period, as it would a space, but `claude mcp` limits names to letters, numbers, hyphens, and underscores. This check is the most common reason an import fails; a configuration that fails validation or a block from the organization's MCP policy can also cause it. Priya renames the entry to `team_notes` in `claude_desktop_config.json` and runs the import again. She could instead have added the server under that name with `claude mcp add` or `claude mcp add-json`.

**Marco's case: a policy.** His organization's managed settings set `strictPluginOnlyCustomization` to a list that includes `mcp` (the value `true` would have the same effect here). Every server he selects is reported as not imported, each with this reason:

```text
Cannot add MCP server: your organization's managed settings allow only MCP servers that plugins provide. Install a plugin that provides this server, or ask your administrator to make it available.
```

He then tries `/import`. It shows the same message for each MCP server it attempts, and it still imports the other items it found.

Marco resolves his two servers separately. A plugin provides the first, so he installs that plugin. For the second he asks his administrator, who can distribute it in a plugin. Because this one is a remote HTTP server, the administrator can also supply it through `managedMcpServers`, a route available for remote HTTP or SSE servers.